Seven topics make up the starting intake for an immigration client at a law school clinic: status, entry, prior applications, country conditions, family, criminal history and timeline urgency. A housing client's starting intake has five: housing type, what happened, lease, habitability and timeline. These lists are the Immigration and Housing generic intake defaults in the legal-clinic plugin of the anthropics/claude-for-legal repository, where the `build-guide` skill shows supervisors the same defaults that `client-intake` relies on.